**Effort and thinking on recent Claude Opus and Sonnet models**

Two request settings in the Claude API shape how a recent model reasons before it answers. The `thinking` parameter selects the mode, and `output_config.effort` controls the depth. How they interact depends on the model, and Claude Opus 5 differs from its successors. The examples here are written as Ruby SDK hashes.

On Claude Opus 5, thinking is a default that can be overridden. A request that says nothing about `thinking:` gets adaptive thinking, exactly as if it had sent `{ type: "adaptive" }`. That reverses the behavior of Opus 4.8 and Opus 4.7, which did not think when the parameter was missing. Effort starts at `high`. A developer may send `{ type: "disabled" }`, but only with effort at `high` or below. At the `xhigh` and `max` levels the disabled setting produces a 400. Because the default is `high`, disabling thinking on Claude Opus 5 without touching effort falls inside the accepted range.

Claude Opus 5.5, Claude Opus 5.6 and Claude Sonnet 5.6 remove the override. Thinking always runs, `{ type: "disabled" }` fails with a 400 regardless of effort, and a thinking budget fails the same way. Effort is the control for depth on these three models, and its default is `medium`.

Code that disabled thinking successfully on Claude Opus 5 therefore breaks when pointed at `claude-opus-5-6`. The repair is to drop `thinking` or send `{ type: "adaptive" }`, then choose a depth through `output_config.effort`.